**What does `message.Validate()` do in the Anthropic C# SDK, and why would I call it?**

It checks upfront that the response is completely well-typed, something the SDK skips by default. In rare cases the Claude API might return a response that doesn't match the expected type. The call itself doesn't throw then. `AnthropicInvalidDataException` appears only if your code directly accesses the affected property. Calling `Validate` right after the request checks that one response in full:

```csharp
using Anthropic;
using Anthropic.Models.Messages;

AnthropicClient client = new();

MessageCreateParams parameters = new()
{
    MaxTokens = 1024,
    Messages = [new UserMessageParam { Content = "Hello, Claude" }],
    Model = Model.ClaudeOpus5_6,
};

var message = await client.Messages.Create(parameters);
message.Validate();
```

Use it where you'd like the check to happen before the message is passed to other code.